**SDK error before sending, with refusal fallback middleware registered**

An error that the Claude SDK raises locally, with no request sent to the API, can come from specifying fallback in two places. The client-side refusal fallback middleware (beta) retries refused Create a Message requests using a list configured on the middleware. It rejects any request it handles that also sets the request-level parameter. If you see this failure, the field to look for and remove from the request is `fallbacks`.